**A step to remember when splitting work into a new organization**

A team that creates a separate organization for staging, under the account that already holds its production organization, starts that new organization without the production one's arrangement on prompt and response storage. Nothing carries over automatically on the Claude API, Claude Platform on AWS or Claude Models on Google Cloud (Anthropic managed). The team has to have its Anthropic account team enable zero data retention (Legacy ZDR) for the staging organization as well.